**Worked example: reading a thinking capability**

A developer wants to know which `thinking.type` values a Claude model will accept. The beta Models API offers `GET /v1/models` to list the available models and `GET /v1/models/{model_id}` to get a specific one. Thinking support is described by `BetaThinkingCapability`, which consists of a `supported` boolean and a `types` field of type `BetaThinkingTypes`. The values below are invented for illustration and describe no particular model.

```json
{
  "supported": true,
  "types": {
    "adaptive": { "supported": true },
    "between_tools": { "supported": false },
    "disabled": { "supported": true },
    "enabled": { "supported": false }
  }
}
```

The `types` field has four keys, `adaptive`, `between_tools`, `disabled` and `enabled`, and each one has to be read separately.

Suppose the developer first wants to set a thinking budget. That calls for the type `enabled`, which is extended thinking with a caller-set `budget_tokens`. Here `enabled` is false, so this model does not accept it, although the outer `supported` is true.

The developer next checks `adaptive`, the type under which the model decides whether and how much to think. That key is true, so the model accepts the type.

Finally, the developer might assume that a false `enabled` implies something about `disabled`. It does not. The API reference gives this very combination, `enabled` false while `disabled` is true, as its example of why the keys of `BetaThinkingTypes` are independent.